# Code review: options in a TypeScript Claude Agent SDK script

The change under review adds an agent written with the Claude Agent SDK for TypeScript:

```typescript
import { query } from "@anthropic-ai/claude-agent-sdk";

for await (const message of query({
  prompt: "Review utils.py for bugs that would cause crashes. Fix any issues you find.",
  options: {
    allowedTools: ["Read", "Glob"],
    permissionMode: "acceptEdits"
  }
})) {
  if (message.type === "result") {
    console.log(`Done: ${message.subtype}`);
  }
}
```

**Shape of the call.** This is the minimal pattern, and it is correct. `query` is imported from `@anthropic-ai/claude-agent-sdk` and receives one object with two fields. `prompt` tells Claude what to do, and `options` holds the agent's configuration.

**The prompt.** The author asked whether the text should name the tools to call. It doesn't need to, since Claude figures out which tools to use from the task itself.

**Approvals.** Everyone who merges this should understand the two options. `allowedTools` pre-approves the tools it lists, here `Read` and `Glob`. File changes are covered by the other line: `permissionMode: "acceptEdits"` auto-approves file edits, so the agent's changes to `utils.py` are accepted automatically. If the script is ever ported to Python, the same settings go into `ClaudeAgentOptions` as `allowed_tools` and `permission_mode="acceptEdits"`.

**Room to grow.** These two fields are only part of what `options` accepts. `systemPrompt` and `mcpServers` are among the others. Should the team want the fixes to follow a style guide, a system prompt is one added field:

```typescript
options: {
  allowedTools: ["Read", "Glob"],
  permissionMode: "acceptEdits",
  systemPrompt: "You are a senior Python developer. Always follow PEP 8 style guidelines."
}
```